Kofi is a telecom engineer moving a manufacturer onto Zoom Phone. The company brings numbers from its own carrier, and he also needs to update the numbers at one site that have not been assigned yet. He asks which permissions his integration must request for those two steps.

The granular OAuth scopes reference in the Zoom plugin, found in Anthropic's knowledge-work-plugins repository, gives each step its own scope. The endpoint Add BYOC phone numbers is listed with `phone:write:byo_carrier_number`. The endpoint Update a site's unassigned phone numbers is listed with `phone:update:site_number`, a different scope from the `phone:update:number` used for Update a phone number. Both come with an `:admin` or `:master` suffix:

```
phone:write:byo_carrier_number:admin
phone:write:byo_carrier_number:master
phone:update:site_number:admin
phone:update:site_number:master
```